Amara expected an approval prompt. Her Claude Code plugin saves a summary file, and she planned to accept the write when asked, but the test run finished with no question and no file.

Runs of `claude plugin eval` (Claude Code v2.1.269 or later) never pause for permission. When a built-in tool needs a grant that the command line didn't give, Claude Code takes that tool out of the session, so Claude has no way to call it.

The progress output shows the cause: a tool that a case asked for without receiving a grant is listed as `not granted`. Amara finds `Write` marked that way and grants it up front with `--allow-tools`, which applies to every case in the run:

```bash
claude plugin eval . --allow-tools Write
```